The approval block is the fixed format that the Change Playbook of the ad-manager skill, part of Anthropic's small-business plugin, tells Claude to use for every proposed ad change. It has the same shape each time, puts dollars first, and is short enough that the owner should be able to decide without scrolling.

```
Change:      <what, named exactly as it appears in the ad account>
Costs today: <$ per month at current settings>
After:       <$ per month after the change>
Net:         <$ change per month, plus the expected effect on results>
Reversible:  <Yes or No, and how>
Proceed?
```